A support engineer at a podcast hosting company is rewriting a runbook that mentions the Anthropic Console, Anthropic Docs, and the Anthropic Help Center. New hires can't find those names anywhere and ask whether the products were shut down.

They were renamed. On September 16, 2025, Anthropic unified its developer offerings under the Claude brand:

- Anthropic Console (console.anthropic.com) became Claude Console (platform.claude.com).
- Anthropic Docs (docs.anthropic.com) became Claude Docs (docs.claude.com).
- Anthropic Help Center (support.anthropic.com) became Claude Help Center (support.claude.com).

The Claude Console was to be available at both URLs until January 12, 2026, after which console.anthropic.com would automatically redirect to platform.claude.com. The documentation moved again on November 19, 2025, to platform.claude.com/docs, so the runbook should use that address for docs.